**Memory version endpoints in the Claude API beta**

Memory versions in the Claude API beta have three endpoints, all nested under a memory store, which the path identifies by `memory_store_id`. List Memory Versions and Retrieve a Memory Version are GET requests, and Redact a Memory Version is a POST. A related endpoint, Delete a Memory, works on the store's `memories` path instead and takes a `memory_id`.

```
GET    /v1/memory_stores/{memory_store_id}/memory_versions
GET    /v1/memory_stores/{memory_store_id}/memory_versions/{memory_version_id}
POST   /v1/memory_stores/{memory_store_id}/memory_versions/{memory_version_id}/redact
DELETE /v1/memory_stores/{memory_store_id}/memories/{memory_id}
```